A hospital supply company gives Claude Enterprise to both its warehouse coordinators and its engineers. The Owner, Priyanka, wants the coordinators to have a short list of models and the engineers a longer one. Choosing which model conversations open with hasn't been enough, since that only sets where they begin.

Model access is the setting for this. In Claude Enterprise, it determines which models are available at all. It can be applied across the whole organization or to a custom role, a role that sets which features its members can access. Priyanka can place coordinators and engineers in different custom roles and give each role its own set of models.

It is one of the model settings, which shape how many tokens a task uses. It pairs with Default model, which picks the model that new conversations start on.